**`DISABLE_TELEMETRY`, `DO_NOT_TRACK` and plugin hint prompts in Claude Code**

`DISABLE_TELEMETRY`, `DO_NOT_TRACK` and `CLAUDE_CODE_DISABLE_NONESSENTIAL_TRAFFIC` are examples of variables that leave a Claude Code session with analytics off. Such a session never shows the install prompt that a CLI requests with the `<claude-code-hint />` tag for its official-marketplace plugin. A session on a third-party provider such as Amazon Bedrock doesn't prompt either, because the automatic telemetry opt-out applies there.